Amara runs automation for a recruiting firm. One of her helper agents ranks candidates, but it can't start until another has researched the role, while a third could estimate salary straight away. She was planning to hard-code that order in a script.

With Claude Managed Agents (beta), the system prompt of the coordinator, the agent that runs the subagents, can set out the hand-offs. It names each subagent and what to send it, when to consult the advisor model, and where to write the final file, such as `/mnt/session/outputs/proposal.md`.

The Claude Cookbook's sales-proposal example (May 3, 2026, default model `claude-opus-5`) includes this step:

```
2. Send the prospect's industry, size, and (once the researcher reports back) their priorities to case_study_picker.
```

That coordinator starts the researcher and pricing modeler in parallel. It runs the case-study picker only after the researcher reports, because the picker needs those priorities to score relevance.